The Vercel plugin for Claude Code connects Vercel's deployment platform to a developer's everyday workflow. According to its marketplace listing on claude.com, the integration enables three kinds of work: deploying to production, monitoring logs in real time, and configuring the project. All three happen inside the coding environment, so the developer does not have to leave Claude Code to carry them out.